Sofia asks Claude, during a Claude Code session, to install a plugin for her and skip the confirmation question. Claude runs the install through its Bash tool with the skip flag included, yet the flag has no effect.

The flag is `-y, --yes` on `claude plugin install`. It accepts the displayed install command without the `Run this command now?` prompt, which appears for plugins whose marketplace entry runs an install command or sets a `headersHelper`. However, `-y` is ignored when the command runs inside a Claude Code session, such as from the Bash tool or from a hook.

The fix is for Sofia to open her own terminal and run the command there:

```bash
claude plugin install formatter@my-marketplace -y
```